Arjun writes authorization rules for an internal tool and reviews Claude Code's work on a small laptop screen. He wants a pared-down display with only what he asked, a brief note of what was done, and the answer. He would also like his Cedar policy files to be easier to read.

Claude Code 2.1.97 added both. The pared-down display is the focus view, toggled with `Ctrl+O` in `NO_FLICKER` mode. It shows three things: the prompt, a one-line tool summary with edit diffstats (short counts of what an edit changed), and the final response. The toggle was added for `NO_FLICKER` mode, so Arjun needs to be in that mode to use it. The same release added syntax highlighting for Cedar policy files, covering the `.cedar` and `.cedarpolicy` extensions.